**Is there a way to use Claude with my Excel files?**

*Question:* I spend most of my day in spreadsheets. Does Anthropic have anything made for Excel specifically? I'm not even sure what to search for.

*Answer:* Yes. Anthropic makes a product called Claude in Excel, which also goes by the name Claude for Excel, so either term works when you search. It is something you install, and once installed it lets you use Claude with your Excel workbooks. The two names refer to one product, so there is no need to choose between them. Claude in Excel understands your entire workbook, from nested formulas to dependencies across multiple tabs.